`UpdateSession` authorizes six routes on Claude Platform on AWS:

```text
POST /v1/sessions/{id}
POST /v1/sessions/{id}/events
POST /v1/sessions/{id}/resources
POST /v1/sessions/{id}/resources/{id}
DELETE /v1/sessions/{id}/resources/{id}
POST /v1/sessions/{id}/threads/{id}/archive
```

Because every write to an existing session's events, resources or threads maps to this IAM action, a policy denying `aws-external-anthropic:Create*`, `Delete*` or `Archive*` still permits sending events, adding or deleting session resources, and archiving session threads.